**How much should I write about each helper script in my Agent Skill?**

*I've got a few Python utilities bundled and I'm unsure whether Claude needs a long explanation of each. Is there a format that works well?*

Three items make a good entry in the Skill's instructions: the script's name with a one-line purpose, the exact bash command, and the output format. For a script that pulls form fields out of a PDF:

````markdown
**analyze_form.py**: Extract all form fields from PDF

```bash
python scripts/analyze_form.py input.pdf > fields.json
```

Output format:
```json
{
  "field_name": {"type": "text", "x": 100, "y": 200},
  "signature": {"type": "sig", "x": 150, "y": 500}
}
```
````

The first line tells Claude what `analyze_form.py` is for, the command shows how to invoke it, and the JSON sample shows what lands in `fields.json`. Repeat the same layout for your other utilities.